**Offering ZDR from several organizations**

Suppose two of your organizations on Claude Platform offer zero data retention (ZDR) to your customers. Finish separating eligible customers' traffic from other traffic in both before an admin accepts anything, because acceptance in one organization can switch on ZDR in another that is linked to it. The number of acceptances depends on linking too. Each organization needs its own acceptance of the Platform Zero Data Retention terms, except where the organizations are linked.